`response.usage.inference_geo` is the Anthropic Python SDK attribute that shows where inference actually ran for a Claude Messages API call. It reads the `inference_geo` field of the response's `usage` object, which also holds the token counts:

```json
{
  "usage": {
    "input_tokens": 25,
    "output_tokens": 150,
    "inference_geo": "us"
  }
}
```

In this example the request consumed 25 input tokens, produced 150 output tokens and ran in the US. The field shares its name with the request parameter, available on Claude 4.6 and later models, that selects the geography.